An open-source home-automation hub ships sample configs for turning typed commands into device actions. Bug reports say that four of the oldest samples no longer work against the Claude API, and the maintainer wants to know whether the hub or the samples are at fault.

The samples name retired models, which are no longer available:

- Claude Haiku 3 (`claude-3-haiku-20240307`): retired Apr 20, 2026
- Claude Haiku 3.5 (`claude-3-5-haiku-20241022`): retired Feb 19, 2026
- Claude 2.1 (`claude-2.1`) and Claude 2.0 (`claude-2.0`): both retired Jul 21, 2025

Those dates cover the Claude API, Claude Platform on AWS, Microsoft Foundry and Claude Models on Google Cloud (Anthropic managed). Amazon Bedrock and Claude Models on Google Cloud (Google managed) set their own. Fast command routing suits Claude Haiku 5.5, the current Haiku. The maintainer can get its exact ID from `client.models.list()` in the Python SDK instead of guessing it.